**Client or server: where do context editing and compaction happen?**

*I have the Claude memory tool running and want to add one of them. I believed both were summarizers.*

Only compaction summarizes. It runs server-side and automatically summarizes the whole conversation when the conversation approaches the context window limit. Context editing is more selective: it clears specific tool results on the client.

| | Context editing | Compaction |
| --- | --- | --- |
| Action | Clears specific tool results | Summarizes the whole conversation |
| Location | Client | Server |

Either one pairs with the memory tool, which stores files under `/memories` that Claude reads back on demand, so both are options for managing a long-running conversation.